**I only save the session ID when my Claude Agent SDK run succeeds, since failed runs don't have one. Right?**

That loses IDs you could have kept. An error result carries `session_id` just as a successful one does, so assign it inside the `query()` loop before you check the subtype.

```python
if isinstance(message, ResultMessage):
    session_id = message.session_id
    if message.subtype == "success":
        print(message.result)
```

```typescript
if (message.type === "result") {
  sessionId = message.session_id;
  if (message.subtype === "success") {
    console.log(message.result);
  }
}
```

The exception is a connection or process failure. Those yield no result message at all, so the variable keeps its starting value: `None` in Python or `undefined` in TypeScript. Also wrap the loop in `try`/`except` or `try`/`catch`, because a single-shot `query()` raises after an error result.